401 Unauthorized and 403 Forbidden divide the Compliance API's key problems between them. The first covers a key that is not recognized, has been deactivated or has expired; re-enable or replace it. The second covers a missing scope or the wrong key type; create a key that carries the scope, or use the right type. Resend only after the change. On a project or file delete, a 403 can also be a delete refused by organization settings.